Suppose a document is hosted on a website and needs to reach the Claude API as a file. The Anthropic TypeScript SDK lets you hand over the `Response` that the built-in `fetch` returns, with no conversion step. That `Response` is one of four values an upload parameter can hold; the others are a web `File` instance, a Node.js `fs.ReadStream`, and the result of `toFile`, which is imported with `import Anthropic, { toFile } from "@anthropic-ai/sdk"`. Any of them can go in the `file` parameter of `client.files.upload()`.

```typescript
import Anthropic from "@anthropic-ai/sdk";

const client = new Anthropic();

await client.files.upload({
  file: await fetch("https://somesite/file")
});
```